Before a Monday leadership meeting, a chief of staff needs three answers that normally come from three different people: how signups have trended, what a company policy says, and where a big renewal stands. Nobody has replied to his messages yet.

Claude Tag in Slack offers a starter prompt for each kind of lookup. For a data question:

```text
show signup growth by week, and explain the dips discussed above
```

To find an answer in the docs:

```text
what's our policy on data retention, and which doc says so?
```

To pull deal state:

```text
what's the state of the Acme renewal?
```

He replaces Acme with his own customer's name. What Claude can do differs per channel, so asking `@Claude what can you access from this channel?` first shows him whether these lookups are possible there.